Rafael works in a small iTerm2 window on his laptop, attached to tmux. He has gone through the versions, the tmux options and fullscreen rendering, and he isn't using `-CC`. The Claude Code mod he relies on for flame graphs keeps showing dimmed text instead of the graph.

One more condition applies to a mod's `Image` element when tmux runs inside iTerm2: the tmux window can be no bigger than the iTerm2 window. Rafael can check by running this in that tmux window:

```bash
tmux display-message -p '#{window_bigger}'
```

An output of `1` means the tmux window is too big. He then makes the tmux window fit inside the iTerm2 window and restarts Claude Code. Drawing an `Image` inside tmux requires Claude Code v2.1.310 or later and tmux 3.3 or later, with iTerm2 at 3.5 or later.